To save money on a Claude-powered recipe assistant, a developer adds a paragraph to the system prompt that discourages a wasteful habit. The habit fades as hoped, yet cost per request stays where it was.

The paragraph has a price of its own. A standing directive is sent with every request, so it must save more than its tokens cost. The way to judge it is to charge the edit its token mass at the real cache-adjusted price, meaning the price that reflects how much of the input is read from the prompt cache.

This outcome has been measured: a 650-character directive produced exactly the predicted behavior change and still only tied on cost, since its per-request mass cancelled the saving. The developer should subtract the directive's per-request cost from the saving and keep it as a cost measure only if the net is positive.